An API maintainer has a review question that returns several answers, one of which says whether a change breaks clients. He copied a condition from a teammate whose question returns a single rating, and he can't see how it would pick his breaking-change answer.

In Claude Approvals (public beta for Team and Enterprise plans), these questions are classifiers, and each answer that a definition declares in `def.yml` is an output. A rule's condition reads outputs in two ways.

The name alone reads the classifier's only output, as his teammate's does: `"repo/change_risk <= medium"`. The `.output` form adds a dot and the output's name, and reads that one output. It is required when the definition has several, so he writes `"repo/api_review.breaking = yes"`. In the output's definition, he puts quotes around the values `"yes"` and `"no"`.